Farida runs operations at a small logistics firm and wants to link several internal systems with automated steps. Her developer likes writing code, while she prefers something she can see and rearrange on screen. They need one tool that serves both of them.

n8n is built for that mix. According to a Claude customer case study, n8n lets technical teams build, orchestrate and deploy reliable AI workflows and agents, combining the speed of a visual builder with the flexibility of custom code. The company is a medium-sized software business in the EMEA region and uses the Claude Platform. The case study said n8n had earned more than 170,000 GitHub stars, which placed it in the top 50 projects of all time, and that its customers ranged from solo founders to Fortune 100 companies.